**Q: We want to roll out MCP revision 2026-07-28 to a few customers first. What should `server/discover` return for everyone else?**

Rolling out account by account is the one case in which accounts can get different answers. For accounts that don't have revision 2026-07-28, respond with error `-32022` as a JSON body with HTTP status `400`, and list the revisions that they can use in `data.supported`.

Otherwise, a Claude connector that offers file transfers through the experimental `io.modelcontextprotocol/files` extension gives every account the same `server/discover` response. In either setup, answer well within two seconds, and answer in the same way on every instance of your MCP server. Neither `-32022` nor a `401` for a missing or expired token stops file transfers for other accounts, but other errors can.